**The "Always start with the default model and effort level" setting**

**Always start with the default model and effort level** is a setting that an organization Owner can turn on at claude.ai/admin-settings/models. Once it is on, any default effort level that the Owner sets overrides the effort level in Claude Code's user, project and local settings. The effort level controls how much the model reasons. The Owner's level has a limited reach: it applies to the organization default model only.